A grant-screening startup wants to know what each bulk screening job consumed. The developer searches the job's status events for token counts and finds none, then wonders whether these jobs are tracked at all.

They are. With dynamic workflows in Claude Managed Agents (beta), the agent starts a workflow run that works through many pieces on separate threads. Every model request the run makes is counted in the session's usage and against the session's budget, so a session budget covers run activity too.

The figures simply live elsewhere. Workflow run events hold no usage numbers, but every thread belonging to the run reports its own `usage`. For a breakdown, read the threads: `client.beta.sessions.threads.list(session_id)` (`GET /v1/sessions/{sid}/threads`) lists a session's threads, and `GET /v1/sessions/{sid}/threads/{tid}` retrieves one. Take `usage` from those that belong to the run.